**The memory version endpoints and their three jobs**

The memory version endpoints expose the history of a Claude Managed Agents memory store (beta), where each mutation to a memory is saved as an immutable `memver_...` version. Their first job is auditing: they show who changed what and when. The second is giving access to a prior snapshot, either to inspect it or to restore it by writing its content back. The third is redact, which scrubs sensitive content out of history. In the Python SDK these calls are `list()`, `retrieve()` and `redact()` under `client.beta.memory_stores.memory_versions`.